The FDE Residency, short for Frontier Deployed Engineer Residency, is the first program of Anthropic's Claude Frontier Academy. It is in early access with a select group of customers and partners, and Anthropic expects to expand it to meet demand. In the meantime, customers can register their interest with their Anthropic account team, and partners can do so with their partner manager.